`LanguageModelSession` is used with Claude exactly as it is with any other Foundation Models provider, once a Swift app adopts the beta Claude for Foundation Models package. Four capabilities work the same way as with Apple's on-device model: `respond(to:)`, streaming, guided generation and tool calling. Each session is handed a model, and the app decides session by session whether that model is Claude or the on-device one.

```swift
let session = LanguageModelSession(model: model)
```